Most clients of a small developer-tools company use its finished chat widget, but a robotics lab wants something different: to buy API access to Claude from the company and write its own calls.

For a platform offering Enterprise Frontier Safeguards (EFS, in beta) on Claude Models on Google Cloud (Google managed), this is a special onboarding case. The lab's user profile, which identifies that end customer on each request, is created with `access_type` set to `passthrough`. With the Python SDK:

```python
client = anthropic.Anthropic()

profile = client.beta.user_profiles.create(
    name="Example Robotics Lab",
    access_type="passthrough",
    policy_attestations={
        "efs_edc_20261119": {
            "type": "list",
            "eligibility_list_id": "elst_011CZkZEw1jJdr7oATSiWoB2",
        },
    },
    workspace_id="wrkspc_01JwQvzr7rXLA5AGx3HKfFUJ",
    betas=["platform-efs-attestation-2026-11-05"],
)
```

The call also marks the profile as eligible, using the eligibility list's ID and the default workspace's ID. The field is spelled `accessType` in Java and PHP, and `AccessType` in C# and Go.